A product designer at a fintech company worries that an AI-made mockup will look like a generic template instead of her company's app. Her team's buttons and form fields already live in a code repository.

In Anthropic's Claude Design she can import that design system, meaning the company's real components, so that Claude builds with them. Imports can come from a GitHub repo, design files, a local codebase, or raw uploads, and she can bring in one design system or several. After an import, Claude builds with her components, checks its output against the design system, and makes corrections before she sees the result. The aim, in Anthropic's words, is output that "looks like your company, not a template."